A small landscaping company runs a scheduling agent with Claude Managed Agents on Amazon Bedrock. Its developer, Tobias, pastes the same notes at the start of every session: which clients want morning visits, which gardens have a locked side gate. He would rather keep such knowledge in one labelled place and hand that place to each session.

A memory store fits this job. On Amazon Bedrock, in the beta API, a memory store is a named container for agent memories, and its object type is `memory_store`. Tobias attaches the store to a session by listing it in the session's `resources[]`. Its ID has the form `memstore_...`, and if he later wants to change its name, description or metadata, he sends that ID to `POST /anthropic/v1/memory_stores/{memory_store_id}`.